**Decision guide: where to take an idea or a question about Claude Quickstarts**

Claude Quickstarts is the GitHub repository anthropics/claude-quickstarts, a collection of projects designed to help developers get started quickly with building applications on the Claude API. Its README names separate destinations for contributions and for support, so the right one depends on what a developer is bringing.

**An idea for a new quickstart project.** The repository welcomes contributions. Anyone with an idea for a project that the collection does not yet have is asked to open an issue or submit a pull request.

**An improvement to an existing quickstart.** The same two routes apply. A suggested change to a project such as the Customer Support Agent, the Financial Data Analyst or the Browser Use Demo goes to the repository as an issue or as a pull request.

**A topic to discuss, or a request for support.** The README invites users to join the Anthropic Discord community at https://www.anthropic.com/discord, which it describes as a place for discussions and support.

**A need for more help.** The README's second support pointer is the Anthropic support documentation at https://support.anthropic.com, offered for additional help.

**A setup question about one project.** Each quickstart comes with its own README and setup instructions, which sit alongside the general steps in the top-level README.

| What the developer has | Where it goes |
|---|---|
| New project idea | Issue or pull request |
| Improvement to a project | Issue or pull request |
| Discussion or support | Anthropic Discord community |
| Additional help | Anthropic support documentation |